Allo is described in its Claude marketplace listing as "an AI-powered sales communication connector that keeps your conversations and CRM in sync without switching tabs." This wording is the listing's own characterization of the plugin. The same text invites users to make Allo a native part of their AI workflow, covering SMS, call transcripts and recordings, and CRM contacts and deals.